# How to run the steps of plugin-dev's create-settings-command.md

In the plugin-dev toolkit for Claude Code, create-settings-command.md is an example slash command that builds a plugin settings file at `.claude/my-plugin.local.md`, where `my-plugin` stands in for a real plugin name. It proceeds in four steps, with a validation rule that applies before anything is written.

**1. Collect preferences.** Use the AskUserQuestion tool to ask whether the plugin should be enabled and which validation mode to use.

**2. Extract the answers.** The result is read by question index, with the index as a string key:

- `answers["0"]`: enabled (Yes/No)
- `answers["1"]`: mode (Strict/Standard/Lenient)

**Before step 3, validate.** The command's implementation notes say to always validate user input before writing. Confirm that the mode is a valid one, confirm that numeric fields are numbers, make sure paths have no traversal attempts, and sanitize any free-text fields.

**3. Create the file.** Use the Write tool to produce `.claude/my-plugin.local.md`.

**4. Report back.** The command instructs Claude to tell the user five things:

- where the settings file was created, namely `.claude/my-plugin.local.md`;
- a summary of the current configuration;
- how to edit the file manually if needed;
- that Claude Code has to be restarted for changes to take effect;
- that the settings file is gitignored and won't be committed.